The Claude Code deep link handler, which turns a `claude-cli://` URL into a terminal session, follows a fixed order when choosing a terminal on Linux and Windows. On Linux it honors the `$TERMINAL` environment variable first, then `x-terminal-emulator`, and then a list of common emulators. On Windows its preference is Windows Terminal, followed by PowerShell, followed by `cmd.exe`.